**We shortened our content retention. Does the activity history shrink too?**

*Admin here. Our organization changed how long chats and files are kept, and I'd like to know whether the Compliance API Activity Feed follows the new setting.*

No, the two are independent. The Activity Feed keeps 6 years of organization activity whatever your content retention policy says. That policy governs chat, file, and project content, which is kept according to the rules configured for your organization. The default is indefinite retention, and a user can delete content sooner than the rules would. As a result, the feed can still show that a project was changed or a file uploaded after the content itself is gone.